# How a Claude Cookbooks `model-check` Review Proceeds, Step by Step

`model-check` is a Claude command in the anthropics/claude-cookbooks repository that reviews the Claude model names used in a pull request. These are the main stages of a review under its instructions.

**Step 1: Take the file list as given.** Claude works only on the changed files that the prompt names explicitly. Searching for further files, or reviewing files that were not listed, is ruled out.

**Step 2: Fetch the allowed models.** Before examining any model reference, Claude retrieves the current list of allowed models from the models overview page:

```
https://platform.claude.com/docs/en/about-claude/models/overview.md
```

**Step 3: Compare each reference with the public list.** The command carries its own list of the public models that it describes as current:

- `claude-opus-5-5`
- `claude-sonnet-5-5`
- `claude-fable-5-1`
- `claude-haiku-4-5`

This built-in list does not have the last word. Where the page fetched in step 2 says something different, Claude is told to trust the fetched page.

**Step 4: Look for names that are not public.** Any internal or non-public model name that turns up in the reviewed files is flagged.

**Step 5: Report on the pull request.** The feedback on whatever issues were found should be clear and actionable. Claude publishes it as a pull request comment with the GitHub CLI:

```bash
gh pr comment $PR_NUMBER --body "your findings"
```

Here `$PR_NUMBER` stands for the number of the pull request, and the text after `--body` is replaced by the findings themselves.